Discord's search API isn't exposed to bots, which leaves the assistant in Claude Code a single way to look back at a channel: pulling its recent history. A call returns at most 100 messages, oldest first. Message IDs appear on each line so they can be used for `reply_to`, the threading parameter of the `reply` tool, and `+Natt` flags the messages that have attachments. The Discord plugin provides this through its `fetch_messages` tool.